It is late in the afternoon, and Yuki, a solo developer making a recipe-planning app, has a working function and a blank space where she should explain it. She knows the code too well to put it into words, and every sentence she tries just repeats the argument names.

She is writing the descriptions for a tool schema for Claude on Amazon Bedrock, the text that tells Claude when to use a tool and what each argument does. A developer who is stuck on this can paste the function into Claude and ask it to write the descriptions. Yuki does so, then checks the result against the best practices: the tool description should explain what the tool does, when to use it and what it returns, aiming for 3-4 sentences, and each property should have a very detailed description.